**I'm an Organization Admin in the Claude Console, but I have no AWS credentials at all. Our platform team owns AWS. Am I stuck on setting up EFS storage?**

No, the work splits between two people. With customer-owned storage in Enterprise Frontier Safeguards (EFS, in beta), your workspace's Sealed Safety Data goes to an Amazon S3 bucket in your company's AWS account. Your part is in the Claude Console: take the setup file and its commands from the **Create in AWS** step of the **Connect storage** dialog and pass both to the platform team. They run the file in AWS. When they report that it's done, you click **Test setup**. Hold on to your own copy too, since the Console stops showing the file and commands after the test passes.